**Checklist: moving an uploaded skill into a repository for Claude Managed Agents**

This checklist applies to the Claude Managed Agents beta (`managed-agents-2026-04-01`), where a session on an Anthropic-hosted `anthropic_cloud` environment discovers skills in a mounted GitHub repository. A skill is a directory whose `SKILL.md` gives a name, a description and instructions.

- **Should it move at all?** Leave it on the Skills API, attached to the agent with `skills=[{"type": "custom", "skill_id": ...}]`, if it serves the whole organization across repositories, if it needs a version history separate from any codebase, or if sessions without a mounted repository need it.
- **Is the path exact?** Use `.claude/skills/<name>/SKILL.md` at the repository root. Session-start discovery skips a `SKILL.md` placed directly in `.claude/skills/`, one nested twice as in `.claude/skills/a/b/SKILL.md`, and one under `skills/<name>/` with no `.claude` above it.
- **Is the frontmatter present?** Missing frontmatter does not hide a skill. The directory name becomes its name and the description is left empty, so appearing in the agent's list does not prove that a description was set.
- **Does the description fit?** Long descriptions are collapsed onto a single line, and text past 2,000 characters is cut. CRLF line endings need no conversion.
- **Did the agent open it?** After sending a matching request, list the session's events with the Anthropic Python SDK, keep the calls to the built-in `read` tool, and look for the skill's `SKILL.md` among the paths.

```python
BETAS = ["managed-agents-2026-04-01"]

for ev in client.beta.sessions.events.list(session.id, limit=1000, betas=BETAS):
    if ev.type == "agent.tool_use" and ev.name == "read":
        print(ev.input.get("file_path"))
```